An event-ticketing chatbot's cleanup job treats any successful response with nothing in it as "already disconnected" and moves on. A new teammate asks whether that rule is always safe.

It isn't. In Linked billing (Claude Platform OAuth, a beta that can change and might not suit production), `POST /v1/user_profiles/{id}/unlink` returns `revoked_connection_ids`, and that list is empty when no connection was active. A `200` with an empty list has a second origin, though: a repeat sent more than a day after the endpoint returned a `503`. That late repeat doesn't revoke what's left of the connections that the failed request ended, so they can keep OAuth tokens or billing access.

If the customer's history includes a `503`, the job should send `auth.claude.com` a revocation request for each `connection_id` stored before the failure, which works at any time.